An infrastructure lead at a media company is asked whether the shared foundations for AI agents should be designed up front, before any project, and whether every later project will need its own.

Anthropic's forward deployed engineering (FDE) playbook of December 7, 2026 calls these foundations the agent platform. It has three parts: the MCP servers that connect the agent to the company's systems, the runtime the agent runs in, and the supporting infrastructure around them.

On a first build, the FDE team typically designs these components alongside the use case, because they are hard to get right in the abstract. After that first build, the platform should carry over. Each new agent in the same business unit builds on it rather than redesigning it.